**Q: I'm new to this. I have a Claude API key, but I can't see where it goes when LlamaIndex is the one calling Claude. Is there a spot for it?**

Put it in an environment variable named `ANTHROPIC_API_KEY`. That is how the Claude Cookbook RouterQueryEngine notebook (March 1, 2024), a Python example of query routing with LlamaIndex, supplies the key:

```python
import os
os.environ["ANTHROPIC_API_KEY"] = "YOUR Claude API KEY"
```

Replace the placeholder text with your real key. The notebook sets the variable before it creates the LLM object, and it passes no key argument when doing so:

```python
from llama_index.llms.anthropic import Anthropic
llm = Anthropic(model="claude-opus-5-5")
```